**Whose name is on the work Claude does from a channel?**

The name attached to an action depends on which access Claude used. If the action was taken under Claude's own account, so that the team can tell who did what, Claude was working in one of the channel's team connections. If it was taken under your name and on your behalf alone, Claude was working in your personal connectors, the tools from your own Claude account. These are the two kinds of access that Claude Tag uses in a channel.